`--max-concurrent-calls` sets how many tool calls of a session the `ant` CLI worker can run at the same time in self-hosted Claude Managed Agents (beta). Its default is `1`, so calls run one at a time. A higher value runs calls concurrently under the same rules as in the SDK, and `-1` turns the limit off. With an `--on-work` script, `ant beta:worker poll` ignores the flag.

```bash
ant beta:worker run --max-concurrent-calls 4
```